**Pairing session: a Python meeting-notes parser on Claude Opus 5.6**

Ines and Tom were moving a parser from Claude Opus 4.5. It used structured outputs, which make the JSON response follow a schema.

Tom pointed to two call sites. One passed a dictionary as `output_format`, and the other passed a Pydantic model named `Notes`:

```python
client.messages.parse(
    model="claude-opus-5-6",
    max_tokens=4096,
    output_format=Notes,
    messages=[{"role": "user", "content": transcript}],
)
```

"Do both need rewriting?"

"Only the dictionary," Ines said. "The parameter is deprecated, and from Python SDK v1.0 a schema dictionary there raises `TypeError`, so that value moves to `output_config.format`. A Pydantic model given to `parse()` or `stream()` is sent as `output_config` by the SDK. It needs no change and no beta header. Wrap the call, though, because `client.messages.parse()` can raise a JSON error, in TypeScript as well."

Tom's other path read the first `text` block and unpacked fields by position. Ines flagged both. On Claude Opus 5.6 an earlier block can contain unfinished JSON, so the last `text` block is the one to read. Optional fields can arrive in any order, as can every field of a strict tool's input, so lookups go by key.

"I made `due_date` required to keep the optional count low," Tom admitted.

"Many meetings set no date. Require it, and Claude Opus 5.6 can fabricate one or miss the schema, and a retry may not rescue you. Make it optional or allow `null`, and you must allow `null` if the prompt requests it. The limits on optional and union-type parameters from Claude 5.5 and earlier models don't apply to Claude Opus 5.6, and the cap on strict tools per request rose from 20 to 256. The other JSON Schema limitations remain."